Platform and engineering teams that want to run custom agents as hosted cloud services can build the agent themselves and leave the runtime to Anthropic. The production scaffolding comes built in: scoped permissions, full execution tracing, managed credential vaults and long-running sessions. Anthropic offers this arrangement on the Claude Platform through a suite of composable APIs for cloud-hosted agents, named Claude Managed Agents.